**Why a session is listed as `myhost-graceful-unicorn`**

A name such as `myhost-graceful-unicorn` at claude.ai/code is Claude Code's last fallback for titling a Remote Control session. Its first part is your machine's hostname, or the value given to `--remote-control-session-name-prefix`. Claude Code uses it only when nothing higher applies. Above it ranks the last meaningful message in existing conversation history, above that a title set with `/rename`, and at the top an explicit name given to `--name`, `--remote-control` or `/remote-control`. To outrank all the others from a running terminal session, pass a name:

```text
/remote-control My Project
```